# Help desk log: three Claude Desktop tickets about files

**Ticket 1: "I deleted a session and can't get it back in the terminal."**
The user deleted a Code tab session, then ran `claude --resume` and could not reopen it. We explained that v2.9939.2 (2026-09-24) changed deletion to remove the session's Claude Code transcript and related files from the computer too, so the command can no longer reopen it. We advised keeping any session that might be needed again in the CLI.

**Ticket 2: "Chat can't use my project folder."**
The user works in our third-party (3P) deployment and had just updated to v2.19675.1 (2026-10-05). That release gave Chat read-only access to project folders in 3P deployments, but only to folders added after the update. Her folder dated from September. She added it to the project again and started a new chat, which are the two required steps. She then asked whether Chat could edit the files, and we confirmed that the access is read-only.

**Ticket 3: "I commented on a line and Claude hasn't answered."**
The user had opened a file in the Code tab's Files pane, clicked the + beside a line, and written a note. Line comments came in v2.19675.0 (2026-10-01), and a comment is sent with the next message. He had not yet sent one. We also showed him the second method: select text and choose Add comment.